A week after connecting an Amazon S3 bucket for a language-learning app, a developer wants to reread the commands her colleague ran in AWS. She looks in the Claude Console and can't find them.

That is expected with customer-owned storage for Enterprise Frontier Safeguards (EFS, in beta), which holds a workspace's Sealed Safety Data in your own bucket. The Claude Console stops showing the setup file and its commands after **Test setup**, its check of your configuration, passes.

For her next bucket, she should work in this order:

1. Open the **Connect storage** dialog and enter the bucket's details.
2. Stop at **Create in AWS** and save both the file and the commands.
3. Send both to the colleague who runs them in AWS.
4. Wait until he has finished, then click **Test setup**.